An in-house recruiter at an engineering firm has an opening that job boards are not filling. The hiring manager wants someone with a specific skill set, several years in the field, a relevant degree and a home within reach of the office.

Candidate sourcing is one of the uses listed for the RocketReach connector for Claude. It sources candidates for recruiting by title, skills, experience, education and location. Each of the manager's requirements lines up with one of these criteria, and title lets the recruiter aim at people who already hold a similar job. RocketReach's Claude marketplace listing says it searches 700M+ professional profiles and finds verified work emails and phone numbers, so the search for candidates and for their contact details can stay in the same conversation with Claude.